A podcast app's Java backend writes every action Claude takes to a debug log, and the developer spots `get_weather` there, although that string appears nowhere in her code. The commute-briefing feature she built only has a class called `GetWeather`.

Nothing is wrong. She is using the Java SDK's tool runner, a beta helper on the Claude API that runs tools when Claude calls them. Each tool is a `BetaRunnableTool` built from an input class, and the SDK takes the tool's name from that class by converting it to snake case. She never typed a name because none is asked for:

```java
BetaRunnableTool getWeather = BetaRunnableTool.of(
    GetWeather.class,
    input -> BetaToolResultBlockParam.Content.ofString("20°C, Sunny"));
```

`GetWeather` therefore reaches Claude as `get_weather`. When she adds an episode search, a class named `FindEpisode` will appear as `find_episode`, so the class name is the thing to choose with care.